A platform engineer, Stefan, opens Snowflake's logs to find out which process ran a certain query. Every entry shows the same shared bot account, used by three scripts and, since last month, by Claude in Slack. He can't tell them apart, and disabling the key would stop all four.

Claude Tag's recommended setup avoids both problems: a dedicated account for the agent in each service. Such an account keeps Claude's activity separately auditable in each tool's logs, and it lets an admin revoke the agent's access without touching anyone else's. Stefan creates a Snowflake service account just for Claude, scopes it to a read-only role, and has that credential used for the connector, which is Claude's own credential for the tool. From then on, Claude's activity appears under its own account, and cutting it off leaves the scripts running.